A few minutes with no visible progress is normal while AWS provisions a Claude Platform on AWS account, since the only indicator is an unchanging banner reading **Sign-up in progress**. A short-lived error during the sign-in redirect, worded "Not found", can also be dismissed. One message does require a click. If opening the setup link produces "Signed in as a different account", you need to be authenticated again under the email address you typed earlier, and the option that does this is **Log out and continue**.